**We're about to run hundreds of benchmark questions through the Messages API overnight. Are the Python SDK's retry defaults good enough, or should I bump something up?**

Bump it up. The Anthropic Python SDK retries only 2 times by default. For a full benchmark run, the Claude Cookbook's agentic search harness sets `max_retries=20` on the client so that a brief overload mid-run doesn't score a question as zero:

```python
import anthropic

client = anthropic.Anthropic(
    max_retries=20,
    timeout=anthropic.Timeout(5.0, read=3600.0, write=600.0, pool=600.0),
)
```

The retries cover connection errors and 408, 409, 429 and ≥500 responses. The long read timeout in that snippet addresses a different problem: server-side tools can run for many minutes before the first streamed event arrives. A higher retry count won't fix server-tool throttling, because those calls return HTTP 200.